A press stops mid-shift for the third time this quarter, and the maintenance lead wants a cause before ordering parts. Typing "the machine is down" or "why does this keep failing?" brings up `breakdown-diagnosis` in Anthropic's Claude for Manufacturing plugin. The skill reads the sensor window before the failure, the machine's repair history including the notes technicians wrote when closing those tickets, photos of what the crew can see, and the manufacturer's troubleshooting tree. It ranks the likely causes and gives the cheapest test that tells them apart, with safety implications always listed first. It also drafts the preventive-maintenance change that would stop the failure recurring. For the wider question, "which machines are hurting us most?", batch mode ranks every machine by how much pain it is causing.